A solo general counsel oversees a parent company, an inactive subsidiary and a partnership being wound down. She needs one record per company that shows what kind of entity it is and whether it is still operating. The entity-compliance skill in Anthropic's claude-for-legal corporate-legal plugin gives each entity in `compliance-tracker.yaml` this record:

```yaml
entities:
  - name: "[Entity Name]"
    type: "[Corporation / LLC / LP / other]"
    state_of_formation: "[state]"
    formation_date: "[date or null]"
    status: "[active / dormant / dissolving]"
    registered_agent: "[CT Corp / National / in-house / other]"
    notes: ""

    jurisdictions:
      - state: "[state]"
```

Her inactive subsidiary fits `dormant` and the partnership fits `dissolving`. The `type` field matters because the skill warns that the filing calendar depends on entity type as well as jurisdiction. The nested `jurisdictions` list holds each place where the entity is registered, and `notes` takes free text.